**Q: Checking an assumption about Claude API user profiles: the program statuses share one set of values, but what "active" means depends on the program. Do I have that right?**

You do. `UserProfileProgramStatus` is a user profile's status in a program, which is a set of capabilities or exemptions that Anthropic approves for the entity the profile represents. The values are `active`, `pending` and `rejected`, and each program's own `status` field says what they mean there.

Enterprise Frontier Safeguards is an example. In that program, `pending` means Anthropic's decision is awaited, `active` means Anthropic has approved the entity, and `rejected` means Anthropic has declined or removed it. There, `active` does not mean that any one feature is approved, so you read the feature you need in `features`.